Noor can't remember the exact effort level names while queuing work in Claude Code's agent view (`claude agents`, research preview). She also set a higher effort an hour ago and wants to take that back.

The dispatch input at the bottom of agent view accepts `/model`, `/effort`, and `/fast` in two forms. When she knows the value, she puts it after the command. When she doesn't, typing the command alone brings up a list to pick from. The value `default` reverses an earlier choice.

```text
/model opus
/effort default
```

The first line sets the model for sessions dispatched afterward, and the second undoes her effort choice. These choices apply only to that window. `/effort`, `/fast`, and `/model` typed alone all require Claude Code v2.1.299 or later.